`not_found_error`, the Claude API's HTTP 404, has four causes. The model ID may contain a typo, such as `claude-sonnet-4.6` written with a dot where the correct ID is `claude-sonnet-4-6`. The ID may belong to a retired model. The model may exist without being available to the calling organization. Finally, the API endpoint itself may be invalid. A 404 is not retryable.